`--git-host-rewrite <from>=<to>` makes the Claude Code self-hosted runner change source URLs of the form `https://<from>/...` into `https://<to>/...` before it clones a repository. It is meant for split-horizon DNS. The flag is unset by default, can be repeated for several hosts, and has no environment variable. The runner executes Claude Code cloud sessions on your hosts in self-hosted environments, which are in public beta on Team and Enterprise plans.

```bash
claude self-hosted-runner --environment-secret-file /etc/runner/secret \
  --git-host-rewrite git.example.com=git.internal.example.com
```